**Q: Strong orchestrator models can check their subagents' work themselves now, so dedicated verifier agents are obsolete, right?**

No, although the first half has support. Anthropic's January 2026 article "Building multi-agent systems: When and how to use them" noted that more capable orchestrator models, like Claude Opus 4.5, are increasingly able to evaluate subagent work directly without a separate verification step. It also said that verification subagents, which are agents dedicated to testing or validating the main agent's work, remain valuable in three cases: when using less capable orchestrators, when verification requires specialized tools, or when you want to enforce explicit verification checkpoints in your workflow.